**Seeing a turn's cost without fetching the session**

To learn what a Claude Managed Agents session has spent as soon as a turn ends, a client that is already streaming events has no need to call `sessions.retrieve`. Whenever the session settles into idle, the stream sends the running token totals, the list cost so far and the budget that was set. Python code (`anthropic>=0.121.0`) reads them from the event, with `session` as a budgeted session:

```python
BETAS = ["managed-agents-2026-04-01"]
with client.beta.sessions.events.stream(session.id, betas=BETAS) as stream:
    for ev in stream:
        if ev.type == "session.usage":
            spent = ev.usage.list_cost
            cap = ev.budget.max_list_cost
        elif ev.type == "session.status_idle":
            break
```

The event type that carries this snapshot is `session.usage`.